When Claude reads a webpage or PDF from a URL through the Claude API, the cost comes from tokens: retrieved content that enters the conversation context is charged at standard token costs. No separate fee is added for the retrieval. A budget for an application built on the `web_fetch` tool therefore depends on how much fetched content reaches the context.